One function, one test file, one review: each is a piece of work that stands alone and ends in a clear deliverable. Cut the pieces much smaller and coordinating them costs more than it returns. Make them much bigger and a worker goes a long time between check-ins, so effort is more likely to be wasted. The middle ground is the right task size for teammates, the independent Claude Code instances in an agent team. Agent teams are experimental and require `CLAUDE_CODE_EXPERIMENTAL_AGENT_TEAMS=1`.